**Briefing: Modern Web Guidance for coding agents**

**What it is.** Modern Web Guidance is a plugin in the Claude marketplace. Its purpose is to keep a coding agent up to date with the latest web best practices, and it does so by embedding current web platform expertise in the agent's context. The listing states that the Google Chrome team backs it.

**How it finds guidance.** The plugin's skill locates relevant guides with a search model that is CPU-efficient and works offline. No API keys are required.

**External calls and telemetry.** According to the listing, the plugin runs entirely offline and makes no external API calls. It does have anonymous telemetry, which can be disabled with this setting:

```
DISABLE_TELEMETRY=1
```

**Reported results.** The listing cites evaluation results that compare agents with and without the guidance:

| Condition | Accuracy |
|---|---|
| Without guidance | roughly 50–57% |
| With guidance | 78–88% |

These ranges are the plugin listing's own report. It gives them for agents generally and does not name the models or agents that were evaluated.

**Points to carry forward.** Search needs no API key, the offline operation and the accuracy gains are claims made in the listing, and telemetry has a single documented off switch.